**Q: I'm new to OAuth. When someone connects my remote MCP server in Claude, how does my authorization server know who Claude is?**

With any of the OAuth authentication types, Claude needs a client identity at your authorization server. It can get one in four ways:

- **Dynamic Client Registration (DCR)**: Claude registers itself as a client.
- **Client ID Metadata Document (CIMD)**: Claude identifies itself with a metadata document, with no registration call.
- **Anthropic-held client credentials**: you create the client, and Anthropic holds it.
- **Customer-entered client**: each customer supplies their own client when they connect.

DCR (`oauth_dcr`) and CIMD (`oauth_cimd`) are supported by default. For Anthropic-held credentials (`oauth_anthropic_creds`), you enter the client in the developer portal. For credentials entered at connection time (`custom_connection`), contact `mcp-review@anthropic.com`.